# Handover Note: Passing a Claude Hill-Climbing Loop to the Next Shift

*An illustrative note from one engineer to another. The project is eval hill-climbing on a Claude-powered contract summarizer: run a fixed eval, change the app, rerun.*

Priya,

I have to stop after round four, so here is what you need.

**Where we are.** I wrote state when each round ended, not just today. Open `_state.json` and the `vN/` directories, one per round, and you can resume from my exact stopping point. Please keep writing state every round in case your session is cut short too.

**The proposer.** Our proposer/analyzer, which reads failures and suggests changes, runs as a long-lived session of its own. Scores alone would not let you rebuild it. The traces and scores it was handed, and its rationale for each change, are therefore stored under the flow directory, where the loop's files live. Add to them as you go.

**Spend.** Cost is a guardrail here. Each round, recompute the cumulative total from the `results.jsonl` files, add the billed usage of failed attempts in `errors.jsonl`, and compare the sum with the ceiling. Ask the app's owner before going over it. If you reach the limit while the test score is clearly still rising, offer to continue instead of halting silently.

**Do not edit.** At scoping, the owner put the prompt's output-format block off-limits. The proposer may find that changing it lifts the score. A gain that breaks a constraint the owner stated is not an improvement, so leave the block alone.

Tomas